**Checklist for an automatic copy made before 5.11492.0**

An automatic copy of earlier third-party sessions that ran on Claude Desktop on 3P before version 5.11492.0 can need manual repair:

* Enter any missing project description again on the project's page.
* Connect a task's folder again if it isn't connected.
* Attach files to sessions again.
* Archive projects and delete scheduled tasks that appear twice and that you don't need.
* Set each scheduled task's permission mode again; until then, every task waits for your approvals.